A cloud engineer on a deployment where a breach would carry severe financial consequences is told that no agent may keep rights it is not using right now. Anthropic's guide "Zero Trust for AI agents" answers with Just-In-Time (JIT) and Just-Enough-Administration (JEA) with automatic expiration. This is privilege scoping, the control over when permissions apply and how long they last, at the Advanced tier, which the guide calls the baseline for high-risk deployments and aspirational for most others. The engineer grants permissions only at the moment of need, scopes access to specific resources for specific durations, and has permissions revoked automatically after task completion or timeout. The guide says JIT/JEA goes further than dynamic privilege elevation by ensuring that no standing access persists beyond what is actively needed.